An eval gives a Claude developer the power to detect which configuration is cheaper at acceptable quality. Each pairing of a model with an effort level is a cell in a model × effort search, and the eval can reveal that a stronger model at lower effort is the cheaper cell. Because that result is detectable, an eval-driven cost search explores model and effort early. Without an eval, a model swap is the riskiest change and is left for last.